**The temporary `0`: how long it lasts after a restore**

The temporary workspace retention of `0` on a restored self-hosted Claude Managed Agents server remains until your usual limit has passed since the restore. Some older releases add a second condition: wait until you upgrade again. When the value goes back, sessions idle for longer lose `/workspace`, so first reset the idle time of those you unpaused. Set each noted value in the running release's files. With no noted value, remove `CMA_SANDBOX_WORKSPACE_KEEP` from `.env` so the default applies; on Kubernetes, `0` is already the default and stays.